**Can I set the Inference hooks file cap to 12.5 MB, and will it apply to every upload?**

Not 12.5, because **Largest file size (MB)** takes whole numbers only, from 1 to 30, so pick 12 or 13. The default is 30, which is also the ceiling: you can lower the limit but never raise it above 30. One MB here is 1,048,576 bytes, so a setting of 12 means 12,582,912 bytes. You can enter the value while **Check files** is still off, though the limit doesn't apply until that switch is on.

It won't apply to every upload either. File checks, a beta part of Inference hooks for Claude Enterprise, don't cover all uploads, and the limit concerns only covered files.